Ravi's team has a Python batch job and a TypeScript web service that both call Claude. The same credential is pasted into each codebase, and changing it means editing two projects.

The Anthropic Python and TypeScript SDKs accept the API key in two ways. It can be passed as a parameter when creating a new Anthropic client. If no key is provided explicitly, the SDK defaults to the `ANTHROPIC_API_KEY` environment variable. Ravi can therefore set `ANTHROPIC_API_KEY` in the environment where each program runs and create the client without passing a key. When one client needs a particular key, he passes it directly at creation, since the environment variable serves only as the default. Both methods appear in the evaluation questions of the Claude Cookbook guide "Retrieval augmented generation", published July 2, 2024.